A search of a repository turns up `claude-opus-4-5`, the ID of the deprecated Claude Opus 4.5. If the project runs on Claude Platform on AWS, the dates that matter for deprecation and retirement are those of the first-party Claude API, whose lifecycle schedule the platform follows. The migration work can be handed to Claude Code with the `/claude-api` command:

```text
/claude-api migrate this project to the latest Claude Opus model
```